**New to Linux here. Virtualization is already on in my BIOS, but I read that my user account needs some kind of permission before Claude Cowork can use it. How do I grant that?**

Add your account to the KVM group. KVM is the hardware virtualization that Claude Cowork relies on in Claude Desktop on Linux (beta), and belonging to that group gives you permission to use it. Open a terminal and run:

```
sudo usermod -aG kvm $USER
```

After the command finishes, log out and log back in; that is part of the procedure, so don't skip it. The permission matters only when you want Claude to run commands on your computer, because unified Claude runs its tasks in the cloud. Local commands also require QEMU and its supporting packages.